Worried about crashes, the developer of a home-renovation estimator wraps one call in extra error handling. It is the call where a chat that began on Claude Fable 5.1 continues on Claude Opus 5.5, with the first model's reasoning still in the history. He also expects to pay for that leftover reasoning.

Neither concern applies to those blocks. Under preserved thinking, a thinking block that the new model can't use never causes an error. Claude Opus 5.5 can't read Claude Fable 5.1's thinking blocks, so the API drops them for that request and doesn't bill them. Claude Opus 5.5 then answers without that reasoning.

Other parts of a switch can still fail. A thinking type that the new model doesn't accept causes a 400 error, and a changed `system`, `tools` or earlier message can get one too.